The Zoom plugin is a Claude plugin for planning, building and debugging Zoom integrations, kept in the `partner-built` directory of Anthropic's `knowledge-work-plugins` GitHub repository. Its OAuth skill includes a reference file, `skills/oauth/references/environment-variables.md`, titled "Zoom OAuth Environment Variables". That file defines four standard `.env` keys for Zoom OAuth:

```
ZOOM_CLIENT_ID
ZOOM_CLIENT_SECRET
ZOOM_REDIRECT_URI
ZOOM_ACCOUNT_ID
```

For each key, the reference states when it is required, what it is used for and where to find it in Zoom Marketplace.